Hannah's Model Context Protocol (MCP) server implements an optional add-on to the core protocol. Her first draft announced it under a short bare key, and a colleague reviewing the code said the name was not valid.

Optional add-ons belong in the `extensions` field of `ServerCapabilities`, the MCP 2026-07-28 object that describes what a server supports. The field lists the optional MCP extensions that the server supports. Each key is an extension identifier, and each value is a settings object for that extension. An empty object means support with no settings.

The colleague was right about the name: keys MUST follow the `_meta` key naming rules, and the prefix is mandatory. A valid identifier looks like `io.modelcontextprotocol/tasks`:

```json
{
  "extensions": {
    "io.modelcontextprotocol/tasks": {}
  }
}
```

Hannah replaces her bare key with the extension's prefixed identifier.